Sam, who builds mobile apps, ran `/remote-env` in Claude Code and got this instead of the expected result:

```text
The cloud environments service returned an empty response (HTTP 200 with no body). This is usually temporary — try again in a moment.
```

Claude Code asks the server for a user's list of cloud environments at several points, including `/remote-env` and creating a cloud session from the CLI. If it cannot read the answer, it says so. The empty-response message is one form. The other says the service `returned a response in an unexpected format`, followed by either `HTTP 200 with a non-JSON body` or `HTTP 200 without a usable environments list`. A teammate of Sam's recalled seeing a raw JavaScript TypeError in this spot, which is what Claude Code displayed before v2.1.236.